A faster, lower-cost complement to Claude Opus 5.5: that is the role Anthropic assigns to the second model in its Claude 5.5 family. The model that fills this role is Claude Sonnet 5.5. A developer who knows Opus 5.5 and wants the quicker, less expensive counterpart that Anthropic pairs with it would look to Sonnet 5.5, whose model ID is `claude-sonnet-5-5`.